Among the workloads that Claude Managed Agents handles best, two are defined by time and by memory. Long-running execution covers tasks lasting minutes or hours that involve multiple tool calls. Stateful sessions cover work in which the filesystem and the conversation history must persist across multiple interactions. Managed Agents is Anthropic's pre-built agent harness, in beta, and a session is a running agent instance within it.